A print-on-demand shop sees an error for a batch layout job, resubmits it, and ends up with two finished batches. The first had kept going.

The job ran as an MCP Task, a long-running MCP call in Claude Managed Agents (beta, header `managed-agents-2026-04-01`) with async tools. Anthropic's server normally checks the task's status until it ends. In some cases it closes the call with an error result instead, and the work might still complete on the MCP server.

The MCP server receives a cancel request when Anthropic's server ends the script, as at an interrupt, or when the task asks for input, which a session can't give. No cancel request is sent when the call reaches its time limit, when the MCP server rejects a status check, or when status checks keep failing. The shop should check its MCP server before resubmitting.